**Q: First time using memory stores in the Claude API beta. Once I have a store, how do I put a memory in it, read it back and change it later?**

Memories are nested under the memory store that contains them, so every path carries the store's ID as `{memory_store_id}`. Reading or changing one memory also needs its `{memory_id}`:

```http
POST /v1/memory_stores/{memory_store_id}/memories               # Create a Memory
GET  /v1/memory_stores/{memory_store_id}/memories               # List Memories
GET  /v1/memory_stores/{memory_store_id}/memories/{memory_id}   # Retrieve a Memory
POST /v1/memory_stores/{memory_store_id}/memories/{memory_id}   # Update a Memory
```

Use `POST` on the `/memories` collection to create a memory and `GET` on it to list the store's memories. With a memory ID appended, `GET` retrieves that memory and `POST` updates it.